**Q:** None of my memory came across when Claude Desktop migrated to Claude Enterprise, though my teammates' did. I had memory switched off in the old setup. If I switch it back on, will Claude retry?

**A:** It won't. In organizations where Anthropic has turned on memory migration, the copy depends on the **Use memory in sessions** toggle in **Settings > Your Claude** in Claude (third-party), the app on your cloud provider. If that toggle is off when Claude Desktop runs the copy, Claude copies no memory for you and doesn't try again, even if you turn the setting on later. The toggle has to be on at the moment the copy runs.